**Claude for Excel: the "Walk me through this workbook" prompt**

Claude for Excel, Claude's spreadsheet sidebar on all paid plans, can explain a workbook that someone else built. A user starts with "Walk me through this workbook" before making any changes, or with the fuller version: "Walk me through this workbook—what's on each tab and how do they connect?" Claude then maps the data flow, showing which cells feed into which sheets, where the assumptions live and how the totals roll up.